**Detecting where a streamed message or block begins**

An application parsing Claude's streaming events may need to know two things before any text shows up: that a fresh message is on its way, and that a new unit of content is opening inside it. That unit, called a content block, is not always text; it may hold tool use or other content instead. The event announcing the new message is MessageStart, and the event announcing the new block is ContentBlockStart.